**Q: I run Claude Code from scripts with `-p`. If the connection drops halfway through a response, does the whole run end in an error?**

Starting with version 2.1.246, the session continues the response by itself. Claude Code 2.1.246 (August 25, 2026) improved non-interactive sessions to automatically continue a response that was cut off mid-stream, instead of ending with an error. The release named three causes of a cutoff: a server error, a connection loss, and a stall.

It applied to `-p` runs like yours, to SDK sessions, and to cloud sessions. The improvement was specifically about responses interrupted partway through streaming. If your scripts run on several machines, `claude --version` tells you which version each one has.